An IT administrator at a logistics firm hears that several employees have asked for the same outside tool to be hooked up, and she wants the names so she can follow up with the most recent askers first.

The beta organization API of the Claude API has an endpoint for this, called List Connector Request Requesters. It lists the members who asked for one directory connector:

```
GET /v1/organizations/connector_requests/{directory_connector_id}/requesters
```

She replaces `{directory_connector_id}` with the ID of the directory connector in question. Each call covers a single connector, so looking into two connectors takes two calls with two different IDs.

The list holds one entry per request and is ordered newest first. The latest request therefore sits at the top, and she can work down from there toward the older ones.